"What address do I paste in?" asks the claude.ai Owner at a wedding-planning startup. The developer has made two internal servers reachable, one for vendors and one for venues, and first sends over the internal hostnames.

Those aren't the right addresses. Each MCP (Model Context Protocol) server behind a Claude Enterprise MCP tunnel needs one custom connector, so the startup needs two. A connector URL joins three pieces: the route name, the tunnel domain shown on the tunnel's page, and the server's path. A route named `docs` on the domain `abc123.tunnel.anthropic.com`, with a server at `/mcp`, gives `https://docs.abc123.tunnel.anthropic.com/mcp`.

With routes named `vendors` and `venues` on that same example domain, and both servers at `/mcp`, the URLs are:

```
https://vendors.abc123.tunnel.anthropic.com/mcp
https://venues.abc123.tunnel.anthropic.com/mcp
```

The path appears here, in the connector URL, while the route's internal URL has none.